A family-history service has two screens powered by the Claude API. On one, hobbyists chat about puzzling ancestors. On the other, an agent searches archives through a chain of tool calls. Both currently show the same spinner, and the developer wants something better for each.

The `display` field on the thinking configuration, which decides what streams while the model thinks, has an option suited to each screen. The chat screen fits a readable summary of the thinking. The archive agent fits the short progress notes that some models write between tool calls.

The summary needs a test on the model in use: on some models it arrives only when thinking ends, so the hobbyist would still watch a blank screen for the whole wait. Values, models and defaults are in the thinking documentation, and each change gets measured on the time until the user first sees anything.